**Q: Been shipping on Azure for years, first Claude deployment in Microsoft Foundry. Give me a decision rule for the hosting option, trade-off included.**

Start with Hosted on Azure, the option recommended for most workloads. Switch to Hosted on Anthropic when one of two things is true: your workload needs a model that is hosted only on Anthropic, or it needs a feature that is available only when hosted on Anthropic.

The price of switching is a narrower choice of deployment type. Hosted on Anthropic supports Global Standard only, while Hosted on Azure supports both Global Standard and US Data Zone Standard.

A practical order is to write down the models and features your app depends on, check whether any of them require Anthropic hosting, and stay with Hosted on Azure if none do.